**From a finished stream to a typed result in Java**

Once a streamed structured outputs response from Claude has been fully collected, a Java application has a `Message` whose JSON still needs to become an instance of its own class. The Claude Java SDK does that mapping through `StructuredMessage`, which handles deserialization automatically. You obtain one by naming the target class in a call to `MessageAccumulator.message(Class<T>)`, on the same accumulator type that gathered the JSON strings from the stream events.